A game developer, Yuki, starts a new session in the Code tab of Claude Desktop and sees the prompt box in the middle of the window. She wants to set which Git branch is involved before Claude begins on an inventory feature, yet she finds no Git controls. The folder she picked holds loose art assets and isn't under version control.

In this centered prompt box layout, the **Branch** option and the **Worktree** switch are at the bottom of the **Runs on** menu, the second control under the prompt box. They are there on a condition: she has selected one folder, and that folder is a local Git repository. Yuki opens the folder menu, the first control, and chooses her game's repository folder. She then opens **Runs on** and finds both at the bottom.